**The `command.run` hook in a Claude Code mod**

`command.run` is the event a Claude Code mod (v2.1.287 or later) handles to answer a slash command. In the example mod `first-mod`, the hook returns an object whose `text` is printed in the transcript, and it never calls `next`, the function that forwards events. Claude Code adds the plugin's name before the text, giving `first-mod: Claude has made 2 tool calls since this mod loaded`. Below, `calls` is the mod's tool-call counter.

```javascript
on('command.run', { command: 'tally' }, async () => {
  return { text: 'Claude has made ' + calls + ' tool calls since this mod loaded' }
})
```